**Keeping Claude out of a Slack channel: disable, don't remove**

It may look as if deleting a channel from Claude Tag is the surest way to keep Claude out of it, but deletion can have the opposite effect. Once removed, the channel falls back to the settings of its Slack workspace, and if those have Claude on, Claude can be on in the channel again. With the Claude Tag API (beta, for organizations on a Claude Enterprise plan), leave the channel set up and send `POST /slack_channels/{id}` with this body, which sets the `enabled` setting to `false`:

```json
{"settings": {"enabled": false}}
```